**Q: Our repo has years of history and is pretty hefty. Is there a size cap when Claude Code uploads it for a cloud session, and what happens if we're over?**

When `claude --cloud` bundles and uploads a local repository, the bundled repository must be under 100 MB. Going over doesn't fail right away, because Claude Code tries smaller forms in order:

1. It bundles only the current branch.
2. If that's still too big, it sends a single squashed snapshot of the working tree.
3. If the snapshot is still too large, the upload fails.

Whatever the size, the directory must be a git repository with at least one commit, so a plain folder or an empty repository doesn't qualify.